**Q: We measured token use on our overnight Claude Sonnet 5 coding agent. Can I reuse those numbers to budget a new pair-programming mode?**

Don't assume they carry over, because these are two different kinds of agent. The overnight one is autonomous and asynchronous: it receives a single user turn and works from there. A pair-programming mode is interactive and synchronous, with multiple user turns along the way. On Claude Sonnet 5, both token usage and behavior can differ between those two setups, so measure the interactive mode separately. For performance and token efficiency in that mode, it helps to use `high` or `xhigh` effort, add autonomous features such as an auto mode, and reduce how many human interactions your users must make.